**You wrote the loop yourself, so look at the other API**

A genealogy site has a homegrown agent. The site's own code calls the Messages API, executes whichever tool Claude asks for, returns the result and repeats. Archive searches are slow, and the developer wants Claude to keep chatting with the user during them. He's about to copy a setting from Claude Managed Agents.

Claude Platform offers async tools, which keep the conversation going during tool calls, in two places. The right one depends on who runs the tool loop. An application that runs its own loop, like this one, should use async tools on the Messages API.

The setting he found, `async_tools` with the value `{"type": "enabled"}`, belongs in a request that creates a Managed Agents session. That version is in beta on select models and uses the header `managed-agents-2026-04-01`.